**Getting a sales deck and feature matrix on a rival product**

A marketer who needs to tell sales how the company stacks up against one competitor can hand the job to Claude Cowork. Given the rival's materials and the company's positioning, Claude sorts the findings into wins, losses and draws. It delivers the result as a PowerPoint sales deck alongside an Excel matrix that compares the two products feature by feature. Claude Academy teaches this workflow as its competitive comparison use case, titled "Build the competitive comparison doc."